Warp's issue triage agent is triggered whenever someone files a new GitHub issue. A GitHub Action fires the agent, which analyzes the issue for complexity and feasibility, assigns labels, and suggests a direction for the fix. It runs off an inner skill file that holds domain knowledge about what each label means and how to research the codebase before acting.